**Decision Guide: One Subject, a Whole Market or a Pursuit? Choosing a GovTribe Skill**

The GovTribe plugin for Claude contains five skills: govtribe-proposal-workflows, govtribe-pricing-data, govtribe-market-intelligence, govtribe-deep-dive and govtribe-capture-workflows. The questions below separate the last three, using the skill descriptions in GovTribe's listing. GovCon here means government contracting.

**Is the question about exactly one thing?** When the subject is a single GovCon record, a single agency, vendor or program, or a single jurisdiction, and the answer needs to be backed by evidence, govtribe-deep-dive is the match. Its description warns against using it for broad market scans or for proposal drafting.

**Does the question concern a market?** Sizing a GovCon market, analyzing buyers or vendors, looking at forecasts or recompetes, and producing recurring intelligence all fall to govtribe-market-intelligence. Two tasks are outside its scope: pursuit-specific capture and proposal drafting.

**Is a decision pending on whether to go after an opportunity?** That is the territory of govtribe-capture-workflows, which assesses government contracting opportunities and pursuit decisions. It is the skill for a bid/no-bid recommendation, which advises for or against bidding. Its description also lists eligibility and vehicle-access gates, how well an opportunity fits, pipelines, incumbents and competitors.

**What if the request is to draft a proposal?** Neither govtribe-deep-dive nor govtribe-market-intelligence should take it, because each description excludes proposal drafting by name.